The claude-tag-data-viz graphing skill notes that matplotlib, which it uses for PNG and SVG charts, handles negative values. It still asks Claude to do two things with such data: check that the y limits include the negative values, and add a zero line when bars go both ways. This appears in the skill's list of gotchas in the anthropics/claude-tag-plugins repository.